To make a small detail in an image readable for Claude, a developer can cut the relevant region from the full-resolution original and hand it back enlarged whenever Claude asks for a closer look. That crop-and-magnify step is the job of a zoom tool. Anthropic's Claude Cookbook shows how to build one in the Python notebook "Giving Claude a zoom tool for reading fine image detail", which was published on November 22, 2025.